**Q: My TRES rollup rule says `subtxType: GAS` in capitals, but I believe the `subTransaction` query wants `"gas"` in lowercase. True?**

True. In TRES Finance's GraphQL API, the `subTransaction` filters `type` and `type_In` take the lowercase FinancialAction value, such as `"gas"`, `"fee"` or `"reward"`. That is the opposite casing from the rollup rule's UPPERCASE `subtxType` enum.

The tres-rollup-review skill in the TRES Finance plugin for Claude Code draws two consequences. A rule's `subtx_type` can be counted exactly with `type: "<value>"`. A rule's `fees: ONLY` setting, which keeps only gas and fee sub-transactions, is roughly equivalent to:

```graphql
type_In: ["gas", "fee"]
```